Telling a manually entered hours figure from one that came off a timesheet is possible when the run detail lists each employee's gross pay, hours and the origin of those hours. QuickBooks Payroll's run detail does this. The payroll-prep skill in Anthropic's Small Business plugin ranks that system equal with Gusto, and has Claude pull its last completed run for the prior-period comparison, along with the roster, employment status, pay type, rate and rate frequency, PTO (paid time off) policy balances, and pay schedule and frequency.